A developer building a code-audit assistant currently chops repositories into small pieces and retypes architecture diagrams as text. He wonders how much of this is still needed with Claude Mythos 5.2, which his verified organization can use.

Claude Mythos 5.2 has a context window of 1M tokens, so much larger pieces fit into one request. It accepts text and images as input, which means diagrams can go in as images, and it returns text. Max output is 128K tokens, the limit on the synchronous Messages API, and a written audit has to fit within it.

Dates matter for newer libraries. The reliable knowledge cutoff of Claude Mythos 5.2, the date through which its knowledge is most extensive and reliable, is June 2026, and its training data cutoff is also June 2026. Material about later releases belongs in the prompt.